**The `/plugin` Errors and Discover tabs as places where problems show**

`/plugin` opens an interactive panel inside a Claude Code session, and two of its tabs can reveal trouble after an install. The **Errors** tab can display messages about a plugin, or its marketplace (the catalog it's installed from), that can't be found, read, or trusted. The same kinds of problem can also show up as a **Discover** tab with nothing in it.